Keeping the environment-wide credential out of the place where an agent's tools execute requires giving each worker something else to authenticate with. A per-session token fills that role: every worker gets the token of its own session, delivered through a pipe on stdin. As a result the environment key never goes into any sandbox. This is how credentials are handled in the NVIDIA OpenShell demo for Claude Managed Agents in the anthropics/claude-quickstarts repository.